Estimating a sprint, a developer at a fish-farming cooperative pencils in a week for code that signs tokens and trades them at login endpoints, so that a water-quality agent can call a supplier's MCP server as itself.

With workload authorization grants (WAG), in beta for Claude Managed Agents and available by request, Anthropic runs that exchange. When a session calls the MCP server, Anthropic signs a grant, a short-lived JSON Web Token (JWT) that identifies the agent and the organization. It sends the grant to the MCP server's authorization server, receives an access token in return, and calls the MCP server with that token.

The cooperative's share is a one-time setup. The developer adds a `wag` credential to a vault, takes the issuer URL from the response, and registers it with the authorization server. The supplier's server has to support WAG.